"It's my own machine, how is that not private?" asks a developer prototyping a knitting-pattern search agent, after the relay refuses to call a tool server at `127.0.0.1`.

In MCP tunnels on Claude Platform, which are in research preview, the proxy forwards requests to upstream MCP servers only in three ranges by default: `10.0.0.0/8`, `172.16.0.0/12` and `192.168.0.0/16`. Those are the RFC1918 private ranges, and loopback (`127.0.0.0/8`) isn't one of them. The restriction is there for server-side request forgery (SSRF) protection.

Loopback can be added to `upstream.allowed_ips`, for local testing only:

```yaml
upstream:
  allowed_ips:
    - 192.168.0.0/16
    - 127.0.0.0/8       # loopback, for local testing only
```

Because this setting replaces the default ranges, the developer also lists `192.168.0.0/16`, where the prototype's other tool server lives.